Spring.new, a platform for building business applications from natural language prompts, found when evaluating multiple AI models that Claude consistently delivered functional code for complex, multi-step development tasks and executed tool calls accurately, according to Anthropic's customer story. CEO Amitay Gilboa said, "With Claude it was about the alignment of the model to the user input and the stability we have with building code and executing tool calls."